An analyst at a cookbook publisher has a sizing notebook that never generates any text. It only asks how large each manuscript chapter is, in the units Claude processes, so the team can plan its editing prompts. She was given `roles/claude.viewer`, and each sizing call comes back with HTTP 403.

The notebook calls the token-counting route of Claude Models on Google Cloud (Anthropic managed):

```http
POST /v1/messages/count_tokens
```

Google Cloud IAM checks `messages.countTokens` on this route. Only permissions whose verb is `get` or `list` are read-only, and `countTokens` is neither, so the Viewer role lacks it. The two predefined roles that carry it are `roles/claude.user` and `roles/claude.admin`.

Granting `roles/claude.user` on the Google Cloud project fixes the notebook. That role also brings every other workspace-resource permission, including `messages.create` for sending messages, so the analyst gains more than counting.